An airline catering company's network architect sketches a plan for the menu-planning assistant that runs on Claude: the company's key sits in an Azure vault reachable only over a private endpoint, with public access switched off. The developer has to say whether Anthropic can work with that.

It can't. Claude's customer-managed encryption key (CMEK) setup for Azure Key Vault doesn't support private endpoints, so `properties.publicNetworkAccess` has to be `"Enabled"`.

The architect can still restrict traffic. The network default action, `properties.networkAcls.defaultAction`, accepts two configurations:

- `"Allow"`
- `"Deny"`, with Anthropic's outbound IP addresses listed in `properties.networkAcls.ipRules`

Choosing `"Deny"` affects the team as well. Its own `az keyvault key` commands, such as the one that creates the key, have to be run from an address that the vault allows.